A good prompt for one particular job does not have to be drafted from a blank page. From May 10, 2024, Anthropic's Developer Console gave developers a way to have Claude do the writing, with the developer guiding it so that the result was high in quality and fitted to the task at hand. The Console tool that provided this help was the prompt generator, and Anthropic announced it with a blog post of its own.